**How should a "stop, use the other folder" message reach Claude Haiku 5.5 between tool calls?**

*First agent here! My user can type while tools run. I figured a system message would give their correction the most weight, so I insert one right after the tool result.*

On Claude Haiku 5.5 and Claude Sonnet 5.5 that placement can backfire. Both are trained to resist prompt injection (instructions smuggled in through tool output), so a system message sitting directly after a tool result may be treated as untrusted text and ignored.

Keep the correction in the user's own turn. Take the `user` message that holds the tool results and, after its last `tool_result` block, append a `text` block with what the person typed. Your harness's own notices stay out of that block.